**Questions a teacher might ask about a `k12-lesson-plan-creation` lesson plan**

These answers come from the output contract (`references/output.md`) of the `k12-lesson-plan-creation` skill in the GitHub repository anthropics/k12-teacher-skills.

*Do I need to add time for passing out papers and moving students into groups?*
The contract puts that time in already. Handing out, regrouping and collecting are counted inside the minutes of the phase that causes them, paced for real students of the grade. The phase minutes sum to exactly the stated period, with no hidden buffer.

*Can my students get through the worksheet?*
The skill instructs Claude to size student work to the class period. The target is a typical student completing the worksheet in the minutes that its phase allows.

*Can I rely on the Materials list when I set up?*
The list and the lesson are required to agree in both directions. Nothing is listed that the lesson never uses, and anything students are sent to appears on the list, whether the instruction comes in a main phase or in an extension.

*How will I find a text that students are supposed to read?*
It is either printed in the package or identified by its exact title.

*Will I have to decode acronyms?*
Every teacher-facing document spells framework names out. A plan says "Science and Engineering Practice" and not a bare "SEP," on the principle that a teacher should never need to look up an acronym.